How long should a program pause when Claude calls the wait tool of async tools on the Claude Messages API? Zero seconds if the same response calls any other tool: gather finished background calls and move on. If `wait` is the only tool called, pause until a running call finishes, within a cap. With a declared maximum of 600 and a call asking for 120, the cap is 120. It is the minimum of `max_wait_seconds` and every integer `timeout_seconds` input.

```python
# running: futures of the slow calls, by tool_use id; limit: the cap, or 0
futures.wait(running.values(), timeout=limit, return_when=futures.FIRST_COMPLETED)
```